A penetration tester, Diego, is checking a rule that lets an agent fetch anything under a public folder. He wonders whether an address that climbs out of that folder would get through.

It can. In `srt-proxy`, the HTTP proxy of Anthropic Sandbox Runtime, a separate decider process judges each request from a `req` frame. The frame's `path` and `query` are the request target as the client spelled it: dot segments and percent escapes are not resolved, and `query` is left out when there is none.

The effect depends on how the decider matches. One that matches paths exactly refuses an unusual spelling of an allowed path. One that matches by prefix has to refuse dot segments (`..`, `%2e%2e`) itself, because `/public/../admin` begins with `/public/` and the upstream may resolve it. Diego should test both spellings against the prefix rule.